**Limiting the impact of a leaked token**

To reduce the harm that a leaked token can do, an authorization server used with the Model Context Protocol (MCP) is advised to keep token lifetimes brief: version 2026-07-28 of the MCP specification says it SHOULD issue short-lived access tokens. A firmer rule covers the case where the client is a public client. There the authorization server has no discretion and MUST follow what OAuth 2.1 Section 4.3.1 describes for refresh tokens, which is refresh token rotation.